While reviewing a colleague's pull request, Amara notices a shortcut. The code checks whether a model accepts one reasoning setting and then assumes the opposite setting must be accepted or refused along with it. She wants to know if that assumption is safe.

It is not. In the beta Models API of the Claude platform, `BetaThinkingTypes` lists which `thinking.type` values a model accepts on requests, and each key has to be read on its own. For example, `enabled` can be false while `disabled` is true. A partial illustration of that case:

```json
{
  "disabled": { "supported": true },
  "enabled": { "supported": false }
}
```

Amara asks for the code to look up the exact key matching the `thinking.type` value it is about to send, rather than inferring one key's value from another.